Knowing when an RBAC (role-based access control) Group came into existence, or when it last changed, takes two read-only strings from the Anthropic Terraform provider. Each one is formatted as an RFC 3339 timestamp. The most recent update time is in `updated_at`, while the creation time is in `created_at`, and the `anthropic_rbac_groups` data source includes both for the groups it lists.